To choose the model, effort level, or fast mode for the next background sessions without changing any settings file, set them inside Claude Code's agent view (`claude agents`, research preview). A setting made there affects sessions dispatched from then on and stays with that one agent view window. You enter it in the dispatch input, where new task prompts go, as `/model`, `/effort`, or `/fast` followed by `Enter`. Check your version: the effort and fast commands, and a bare `/model` with no value, need Claude Code v2.1.299 or later.